The organization makes the offer and accepts the terms, and its customers receive the offering. In this arrangement, a business whose customers use Claude through its product or platform (its end customers, in the vocabulary of Claude API user profiles) extends an offering to them, with the business as the party agreeing to the terms that go with it. The offering is Enterprise Frontier Safeguards, or EFS, and the terms are the EFS terms.